`$client->beta->sessions->create()` starts a Claude Managed Agents session in the PHP SDK. Its `agent` argument can be an array with `type`, `id` and `version`; `environmentID` names an existing environment; `asyncTools` and `title` can be passed as shown. The new session's identifier is available as `$session->id`.

```php
$session = $client->beta->sessions->create(
    agent: ['type' => 'agent', 'id' => $agent->id, 'version' => $agent->version],
    environmentID: $environment->id,
    asyncTools: ['type' => 'enabled'],
    title: 'Quickstart session',
);
echo "Session ID: {$session->id}\n";
```